Yuki's team shares a configuration template for Claude Code that lists several MCP servers, which connect Claude to outside tools. One entry has a blank address, because only the analysts use that server and they fill it in themselves. New hires kept messaging Yuki about a configuration error, and she considered maintaining two templates.

An update removes the need. Claude Code 2.1.208, released July 14, 2026, changed how `/mcp` displays a server configured with an empty URL: it shows as "not configured" instead of as a config error.

Yuki keeps the single template and asks new hires to run `claude --version` to confirm they are on 2.1.208 or later. When they open `/mcp`, the blank entry reads "not configured". Analysts who need that server still have to supply its URL.